**App Attest with Claude Opus 5.6 and Claude Fable (January 5, 2027)**

App Attest support on Claude Platform was extended on January 5, 2027. From that date, apps that use App Attest can call Claude Opus 5.6 and Claude Fable models. The change covers apps on two operating systems, iOS and macOS, and is titled "Claude Opus 5.6 and Claude Fable with App Attest."